A kickoff message that keeps growing is a sign of an unfinished rulebook, according to the Claude Code Migration Kit. The kit's position is that when a migration reaches Step 3 and translation begins, the amended RULEBOOK.md should already be doing the work of the prompt. For that reason its own prompt for launching translation, number 04, `prompts/04-translation-kickoff.md`, is kept brief on purpose.